**Browserbase or Browser Use for clicking around a desktop with Claude? Trying to pick between them.**

Neither one fits that job. The Browser Use driver and the Browserbase Stagehand driver are both for the browser toolset, through which Claude navigates, reads, and interacts with webpages.

A desktop agent uses the computer toolset, where Claude receives screenshots of a desktop and works the mouse and keyboard. That class is in beta in Anthropic's Python and TypeScript SDKs. The partners that publish a driver for it are Daytona and E2B. Daytona's driver is for the computer toolset, while E2B publishes drivers for the browser and computer toolsets alike.